**Help with research strategy and stuck projects**

When a project is stuck, a new idea needs pitching or a strategic decision needs evaluating, Anthropic's Bio-Research plugin points to a systematic method for picking research problems, drawn from Fischbach & Walsh's framework. Its 9 component skills span ideation, risk assessment, optimization, decision trees, adversity planning and synthesis. The plugin calls this skill Scientific Problem Selection.